Why might Claude still reach `uploads.example.com` from one Claude Tag channel after the workspace's Bundle blocked it? That channel's own Bundle may allow the host, and channel Bundles take priority over workspace Bundles when several domain entries (host rules) or credentials match. Only within a single level does the block come out ahead. This ranking is Claude Tag's order of precedence, and it is the reason to inspect all Bundles when a host must stay blocked. The Claude Tag API for this is beta and restricted to Claude Enterprise organizations.